Amara, a graduate student in sociology, is writing a paper on how Anthropic studies the people who use Claude. In her notes she has merged two things into one entry: a system that looks for patterns in chats, and a system that asks people questions. They are separate tools. Anthropic's automated AI analysis tool analyzes patterns within conversations with Claude. Anthropic Interviewer is a research survey tool, powered by Claude, that conducts detailed user research interviews automatically and at scale on the Claude Free, Pro and Max plans. The link between them is that Anthropic Interviewer was built to complement tools like the automated AI analysis tool. Amara should give each its own entry: one examines patterns in conversations, and the other collects interview responses.